When reviewing the network access of a Claude Managed Agents (beta) cloud environment, ask of each host whether you run it or have reason to trust it, and drop it if neither is true. Flag any pattern that begins with `*.`, and flag domains on shared hosting where content can be published by anyone, since both should be avoided. The care matters because a prompt injection could copy files out through any reachable host. The list under review is `allowed_hosts` in `limited` networking.